# How to Upgrade the Zoom Probe SDK Safely

These steps follow the Probe SDK versioning reference in the partner-built Zoom plugin, which lives in Anthropic's knowledge-work-plugins repository on GitHub. The reference tells you to use the plugin's standard SDK upgrade workflow, documented in `general/references/sdk-upgrade-workflow.md`, and it supplies a safe upgrade checklist for the Probe SDK. The items below are drawn from that checklist in its order.

1. **Fix the versions.** Pin the `@zoom/probesdk` version and record both the current one and the target one.
2. **Cross-check the materials.** Compare the get-started docs, the API reference and the behavior of the sample repo.
3. **Test rendering.** Validate all renderer targets in your browser matrix, the set of browsers you test against.
4. **Test both endings.** Validate a diagnostic that runs to full completion, and also the early stop path.
5. **Check the report.** Validate the report schema adapter and downstream consumers.
6. **Align the assets.** Pin the JS and WASM (JavaScript and WebAssembly) assets to the same Probe SDK release, and prevent mixed-version loading.
7. **Plan for caches.** Add a cache-busting strategy for JS/WASM updates, so that updated files are fetched in place of stored copies. The checklist names two options, asset fingerprinting or versioned URLs.
8. **Verify before release.** Confirm how CDN and browser cache invalidation behave, and do so before the production rollout.